**File > New Window: Code session windows in Claude Desktop**

File > New Window opens a session window for Code sessions in Claude Desktop. Version 19.39161.4 (2026-12-18) added several things to each of these windows: a sidebar of its own for switching sessions, a split view of its own, and a name and a color that the user chooses. Third-party deployments were excluded from these additions in that version.